**Q: I came across something called Adspirer while browsing plugins for Claude. What is it?**

Adspirer Ads & Performance Marketing Agent is a plugin listed on the Claude marketplace at claude.com. Its listing describes it as a PPC (pay-per-click), paid social and retail media agent, meaning it works with search ads, ads on social networks and ads on retailer platforms. Its stated jobs are ad management, optimization and reporting. The ad platforms it names are Google Ads, Meta, TikTok Ads, LinkedIn, Amazon, Bing, Walmart and ChatGPT Ads. Two measurement tools are included as well: GA4 (Google Analytics) and Search Console.